A transcript from an earlier agent run is still there unless someone deleted it. This follows from the design of Claude Managed Agents (beta), in which sessions are stateful resources and their transcripts persist until deletion. On the retention side, the product is not eligible for zero data retention (ZDR). The exception to that rule is self-hosted Managed Agents under Legacy ZDR.